**Dependency rules in the anthropic-sdk-rust CLAUDE.md**

The CLAUDE.md contributor guide in Anthropic's anthropic-sdk-rust repository tells contributors to avoid a new runtime dependency unless it is absolutely necessary. An optional integration doesn't add its dependency for users who don't use that integration. The guide also covers the case where an optional dependency can be missing at runtime: the code that needs it fails with an error, and that error names the package to install.